One call and one response can cover both a refused Claude request and its retry. When safety classifiers, which some models have, decline the request, the API can try it again on a fallback model before it replies. Claude Platform names this server-side fallback. On the billing side, a second charge for the prompt-cache write is avoided when the retry on another model is priced as though that model had held the conversation from the beginning, which is fallback credit.